Hana teaches a workshop where students build Claude Code plugins, and several manifests are being rejected. She wants a checklist of what actually gets examined.

Claude Code validates `plugin.json` when the plugin loads, at three levels. Syntax validation requires valid JSON, no syntax errors and correct field types. Field validation checks that `name` is present in a valid format, that `version` follows semantic versioning if present, that paths are relative with a `./` prefix, and that URLs are valid if present. Component validation checks that referenced paths exist, that hook and MCP configurations are valid, and that there are no circular dependencies.

One student's manifest has well-formed JSON and a proper prefix:

```json
{
  "name": "my-plugin",
  "hooks": "./config/hooks.json"
}
```

The student never created that file, so the component level is where the manifest fails.